**Deciding whether the Xata plugin for Claude fits a task**

A person browsing the Claude marketplace can judge the Xata plugin by checking three points against its listing.

**Does the work involve Xata?** The plugin is built around Xata's own resources. Its listing says it is for managing projects on Xata, along with Postgres branches, schemas, data and platform resources. A task such as managing a Postgres branch or a schema on Xata matches that description, and so does a task that concerns the data or the project as a whole.

**What does the plugin bring with it?** The package has a single listed part, a connector. Both the plugin and the connector are called Xata, so the name refers to the marketplace entry and to the component inside it.

**Where does it connect?** The connector's listed destination is api.xata.tech. The listing also states that the management work is done through the Xata MCP (Model Context Protocol) server.

When those three answers suit the task, the next step is the "Add to Claude" link on the plugin's page at https://claude.com/marketplace/plugins/xata. That link opens in a new tab.